**My understanding is that the Zip plugin for Claude only tracks purchase requests and doesn't reach vendor or invoice records. Correct?**

That's mistaken. Request tracking is one part of the Zip plugin in the Claude Marketplace, but its listing also says Claude can look up vendors, agreements, purchase orders, invoices and credit memos in Zip, the procurement platform that the plugin connects to. So a question about a vendor's agreement, a specific purchase order, an invoice or a credit memo falls within what the plugin offers. You ask in plain language, and these lookups use your own Zip data and your own Zip permissions.